**Claude just asked my permission to forward an email from Gmail. If I hit Allow once, am I signing off on future forwards too?**

You aren't. **Allow once** approves only the change Claude is asking about, and Claude asks again next time. Read the request first, then select it if the change is what you want.

Other choices last longer. **Always allow**, in the Gmail connector's **Tool permissions**, lets Claude use a tool without asking until you select **Needs approval** again. **Allow for all scheduled runs** lets later runs of a scheduled task use the tool without asking.